**SEP-2356: Declarative file inputs**

SEP-2356, titled "Declarative file inputs", is the proposal that anchors the Model Context Protocol (MCP) File Uploads Working Group. Around it, the group plans to specify two things: a minimal, schema-level mechanism for declaring file inputs, and the wire format that delivers them. The group's charter, last changed on 2026-10-21, listed SEP-2356 with Draft status. It is therefore a proposal and not an accepted part of the MCP specification.